**Q: My script treats any non-error response from `validate_archive` as a pass, since I figured a broken zip would be rejected outright. Safe?**

No, that script will pass broken uploads. Validate Plugin Marketplace Archive (`POST /v1/organizations/plugin_marketplaces/validate_archive`) in the Claude Plugins API, for Claude Enterprise organizations, does not refuse an archive that it can't read as a plugin marketplace. It answers with an ordinary validation report in which `valid` is `false`.

Have the script parse the response body and test the `valid` field. HTTP errors still occur for problems with the upload itself, such as a 400 for a file part with no filename or a 413 for an archive above 32 MB, but unreadable marketplace content shows up inside the report.